**`client_secret_basic` vs `client_secret_post` vs `none`?**

*Picking `token_endpoint_auth` for a Claude Managed Agents `mcp_oauth` vault credential. Short version, please.*

The field lives inside the credential's `refresh` block and is a discriminated union: its `type` decides the shape. Choose by your kind of OAuth client and by how the secret is sent.

| `type` | Shape | Use when |
|---|---|---|
| `"none"` | `{type: "none"}` | The client is public and has no secret |
| `"client_secret_basic"` | `{type: "client_secret_basic", client_secret: "..."}` | The client is confidential and sends the secret via HTTP Basic auth |
| `"client_secret_post"` | `{type: "client_secret_post", client_secret: "..."}` | The client is confidential and sends the secret in the request body |

The `client_secret` you supply is write-only and is never returned in API responses.